**Q: My understanding is that the policy monitor checks whether conditions attached in triage, like telling people about the AI, are backed up by our policy. Correct?**

Yes. When a sweep by the `policy-monitor` skill in the ai-governance-legal plugin (anthropics/claude-for-legal) reads triage results with CONDITIONAL or APPROVED outcomes, Claude is told to flag conditions that imply policy commitments. The skill's example condition is "must disclose to affected parties", and the question it raises is whether the AI policy says the company does this.

From each such triage result, Claude extracts the use case classified, the tier assigned and the conditions imposed. Two other things get flagged as well: new use case categories missing from the use case registry, and newly approved practices that expand the policy's scope.